# One workspace over time, as the code-modernization progress pane shows it

The code-modernization plugin for Claude Code (GitHub repository anthropics/claude-plugins-official) can keep a live pane beside the transcript as its commands run. For a system in any language, the pane tracks the map of the code, completed steps, each module's progress and the next command. Here is how it changes during a rewrite.

**Before mapping.** The pane understands no programming language, so it builds its first map from the legacy tree. A tree with build files such as Maven, Gradle, npm, .NET projects, Go, Cargo, Python packages or Composer gets a tile per build module. A tree without them gets a tile per source file, and a tree too big for that gets a tile per directory. Tiles are sized by lines of code and grouped by directory.

**After `/code-modernization:modernize-map`.** The map now comes from `topology.json`, and the tiles are grouped by business area.

**While agents work.** A tile lights blue for a few seconds when Claude or an agent reads it and yellow when one writes to it, so a fan-out can be followed across the system. A legend under the map explains the colours that mark how far each module has come.

**After a module is built.** It reads `not verified yet` until something checks it, and the next step shown is the verify command, ahead of starting another module.

**After later edits.** If the module's notes or test reports change after its check, it reads `changed since verified`, and verification is again the next step.

**If the approach shifts.** A rewrite runs map, rules, brief, transform; a same-stack uplift uses delta catalog, baseline, playbook and working copy; a reimagine uses spec, architecture and services. The pane follows whichever has the newest files unless `track` pins one.